A team that wants to operate Claude Managed Agents in its own Kubernetes or Docker Compose deployment needs to be granted access to the self-hosted offering. The request goes to the team's Anthropic account team, which is the contact for access to self-hosted Claude Managed Agents. Members of a Claude Console organization that was granted access earlier sign in and select that organization.